**Q: Got `rank: 0` on a Claude Code `org_claude_code_managed_settings_assignment_deactivated` record. Does 0 mean unranked?**

No, 0 means first. The Claude Compliance API (`GET /v1/compliance/activities`) records this activity when a group with an assigned Claude Code managed-settings profile is deleted. Its `rank` field is the group's place in the ranked list of assignments, counted from 0. The field is optional and can be null, so treat a missing rank differently from a rank of 0.

The record also has `group_id`, the tagged ID of the deleted group (`rbac_group_...`), and `profile_id`, the tagged ID of the profile that was assigned to it (`cmsp_...`). A shortened example:

```json
{
  "type": "org_claude_code_managed_settings_assignment_deactivated",
  "group_id": "rbac_group_...",
  "profile_id": "cmsp_...",
  "rank": 0
}
```